**Vague tool descriptions and automatic permission decisions**

A description such as "Handles tickets" hides whether a custom tool reads a ticket, edits it or closes it. "Close a support ticket and email the customer" makes the changes plain. The difference matters in Claude Managed Agents when the tool's `permission_policy` is `{ "type": "auto" }`, because that policy depends on the tool's name and description. Write the effects into the description of any custom tool, meaning a tool your application executes, that you put under `auto`.